An event ticketing startup wants Claude to look up seat availability from a partner's MCP server, which is hosted remotely. Their Go developer has seen code that connects to an MCP server from the application, converts each tool with `mcp.NewBetaTool` from `github.com/anthropics/anthropic-sdk-go/v2/mcp`, and passes the results to the Go SDK's beta tool runner. He is about to copy that approach.

There is a second route on Claude Platform to consider first. For a remote MCP server that the Claude API can reach, the MCP Connector is the feature to look at. The condition matters: the server has to be reachable by the API. In the `mcp` package route, the Go application holds the session itself, for example through `mcpsdk.CommandTransport`, and keeps it open until the runner is done.